# Questions after updating Claude Code: permission rule warnings by version

**Why does Claude Code warn about path rules that it used to accept silently?**
Before v2.1.210, Claude Code accepted `Write`, `NotebookEdit`, `MultiEdit`, and `Glob` permission rules with a path and gave no warning. From that version on, it says such a rule "is not matched by file permission checks", because only `Edit` and `Read` rules take part in those checks.

**What should a `Glob(path)` rule become?**
Write it as `Read(path)` with the same path. The exception is `--allowedTools`, where a `Glob` rule is accepted without warning.

**And the editing tools?**
`Write(path)`, `NotebookEdit(path)`, and legacy `MultiEdit(path)` turn into `Edit(path)`, which covers all file-editing tools.

**Do plain `Write` and `Glob` rules need rewriting too?**
They don't. With no path attached, they are matched at the tool level and trigger no warning.

**What happened to the `Mismatched parentheses` message?**
Versions before v2.1.260 used it for a rule with unmatched parentheses. Later versions skip a rule that is missing a parenthesis and report it as a "Malformed Tool(content) rule".

**The long warnings no longer print when an interactive session starts. Where did they go?**
Before v2.1.305, an interactive session wrote the full "matches no known tool" and "is not matched by file permission checks" warnings to stderr. From v2.1.305, affected deny and ask rules show as a row below the startup banner:

```text
⚠ Deny rule Write(docs/**) never matches · use Edit(docs/**)
```

An allow path rule gets no row, and the full path-rule warning is in the debug log.